**Q: I use Claude for Government every day but I'm not any kind of admin. I assumed every user could file a priority request with Anthropic. How do I get my problem looked at?**

That assumption doesn't hold for Claude for Government. The prioritized support path is restricted to two roles, Claude for Government Desktop Org Admins and Tenant Admins, and a user with any other role cannot access it. Describe the problem to one of your agency's Org Admins or Tenant Admins and ask them to submit the request on your behalf. They begin by clicking "Support" at the bottom of the Claude for Government admin portal.